**Can a Claude Code mod clean up stray whitespace in my prompt before Claude sees it?**

Yes, by rewriting the `prompt.submit` event. To change what Claude Code acts on, a hook (the mod's event handler) calls `next`, the next handler, with a modified copy of the event `e` rather than the original. This JavaScript hook copies the event with the spread operator and replaces its `text`:

```javascript
on('prompt.submit', async ($, e, next) => {
  // Pass on a copy of the event with its text changed
  return next({ ...e, text: e.text.trim() })
})
```

For a prompt typed as plain text, both the later handlers and Claude receive the trimmed prompt. Passing a changed copy to `next` is the general way to rewrite an event in a mod.